**Q: Planning to feed Claude Haiku 5.5 some book-length prompts, maybe 150,000 tokens. The $0.10 input rate still applies, yes?**

Not at that length. Claude Haiku 5.5 has two price tiers split at 100,000 tokens, and prompts over that length cost five times as much in every category, prompt caching included. Per million tokens:

| Item | Up to 100,000 tokens | Over 100,000 tokens |
| --- | --- | --- |
| Base input | $0.10 | $0.50 |
| 5-minute cache writes | $0.125 | $0.625 |
| 1-hour cache writes | $0.20 | $1 |
| Cache hits and refreshes | $0.01 | $0.05 |
| Output | $0.50 | $2.50 |

A 150,000-token prompt on Haiku 5.5 is billed from the right-hand column.